**Reading the latest piece or the accumulated tool arguments**

While Claude streams tool arguments through the Claude API, an application may want only the fragment that just arrived, for instance to print it, or it may want everything received so far as the current state of the arguments. Both are available on each tool-argument event. The single fragment of JSON is in the `partial_json` property, the JSON built up across all chunks is in the `snapshot` property, and the event that carries the pair is the `InputJsonEvent`.